**`GetAudioHelper()` and `GetVideoHelper()` in the Unity Session Join Pattern**

`GetAudioHelper()` and `GetVideoHelper()` are the two methods on `zoomSdk` that the Unity Session Join Pattern uses to reach helper objects for media. The pattern is a Zoom Video SDK example in the Zoom plugin for Claude (anthropics/knowledge-work-plugins). After the `JoinSession` call, `StartAudio()` on the audio helper starts audio, and `StartVideo()` on the video helper starts video.

```csharp
zoomSdk.JoinSession(sessionName, userName, token);

zoomSdk.GetAudioHelper().StartAudio();
zoomSdk.GetVideoHelper().StartVideo();
```